**Q: I had one Claude Code session message another, and it came back with `Timed out partway: <name> probably didn't get it`. That's a failure, so I should just resend, right?**

Not yet. Look in the receiving session first to see whether the message arrived, and ask Claude to send it again only if it's missing. The wording is "probably didn't get it", so delivery hasn't been ruled out.

The same advice covers `Not confirmed: <name> may still get it`. Both results come from cross-session messaging, where one Claude Code session sends a message to another, and `<name>` stands for the recipient. In each case the order is to check the receiving session and then decide on a resend.